**Is the Monday brief just a data dump, and does it show up on its own every week?**

It includes priorities as well as data. With the `/monday-brief` skill in the Claude for Small Business plugin, Claude ranks what most needs you and gives a short list of things to act on first, each with the reason it made the list. That list comes alongside the sections drawn from your connected tools on a one-page brief.

Weekly delivery depends on you: the brief is ready every Monday morning if you put it on a schedule.